**What `agent_toolset_20260401` turns on**

`agent_toolset_20260401` supplies eight built-in tools to a Claude Managed Agents (beta) agent, all enabled until you restrict them. `read`, `glob` and `grep` read sandbox files, while `write` and `edit` change them. `bash` runs any command, and that includes making requests to allowed hosts. `web_fetch` and `web_search` bring back pages and search results from the web by way of Anthropic's servers.